**Q: Two wishes for my hillclimb report: choose which runtime numbers it shows, and include my grading rubric as written text. Is there a place for either?**

Both have optional top-level fields in the hillclimb v2 `state.json`, the file that the renderer turns into `report.html`:

```ts
perf_fields?: PerfField[],  // { id: string, label?: string, unit?: string }
metrics_md?: string,
```

`perf_fields` names the runtime fields to surface. If it is absent, the renderer uses a default set: `cost_usd`, `in_tokens`, `out_tokens`, `web_searches`, `tool_calls` and `latency_s`.

`metrics_md` is a string holding a free-text rubric in markdown. It is separate from the required `metrics` array, which gives the structured definition of what each example is graded on.